**Q: I assumed the subagent `inline_agents` block in `anthropic_beta_agents` gives an ID and version for each inline agent. Does it?**

It does not. In the Anthropic Terraform provider's `anthropic_beta_agents` data source, `items.multiagent.multiagent_20261001.subagents.enabled.inline_agents` describes whether the agent can define inline agents, which are not saved, when it spawns session threads. It has two nested attributes, `disabled` and `enabled`, and neither of them lists any attributes of its own. The ID and version fields belong to its sibling, `subagents.enabled.predefined_agents`, the list of saved agents that the agent can spawn as session threads. Each entry in that list has `id`, a String, and `version`, a Number.